Cody is the AI workflow builder inside CodeWords, Agemo's platform for creating automations through chat. Agemo picked Claude for its code generation capabilities. Co-founder Osman Ramadan said that the company built its agentic architecture around Claude and designed Cody to excel at producing clean, community-adopted code that aligns with Agemo's best practices.